A real-estate analytics team sells property reports and wants no report to cost more than $2 to produce. Their developer intends to set the agent's limit at exactly $2.

A session budget in Claude Managed Agents (beta, header `managed-agents-2026-04-01`) bounds new work and does not mark an exact stopping point, so a cap at the ceiling leaves no room. Model spend beyond the cap is at most the cost of one model request per thread. The tool calls in that last request's response still run as well, and their web searches ($10 USD per 1,000) and running time ($0.08 USD per hour) add to list cost, the total at public list rates that the budget measures.

She should set `max_list_cost` below `"200"` cents, leaving a margin for one final request on each thread plus the tool calls it triggers.